**Running `/claude-api managed-agents-secure` in order**

`/claude-api managed-agents-secure` has Claude Code check an agent on Claude Managed Agents (beta), together with its environments and vaults, against Anthropic's secure deployment guide. Two steps come first: update Claude Code, and set up the `ant` CLI for the agent's workspace. Then enter the command:

```text
/claude-api managed-agents-secure
```

Nothing is modified. The report lists each setting to change, the recommended value for it, and the questions that only you can answer.